Every new hire at Hiroshi's manufacturing company spends a morning approving Model Context Protocol (MCP) servers one after another. He administers PingFederate and wonders whether it can grant that access centrally.

It can, from PingFederate 13.1 onward. The MCP Enterprise-Managed Authorization extension relies on an ID-JAG (Identity Assertion JWT Authorization Grant), which an identity provider issues and an authorization server accepts in return for an access token. Ping Identity is rated Available for both roles in PingFederate 13.1 and later, meaning a production release with no pre-release label.

The two roles live on different connection types. PingFederate issues ID-JAGs through token exchange on an SP connection, and it accepts them on an OAuth assertion grant IdP connection. Hiroshi first confirms that he runs 13.1 or later, then configures the connection type that matches each role he needs.